The legal-clinic plugin's `research-start` skill, published in Anthropic's claude-for-legal repository, has Claude tag each suggested citation by origin. According to the skill, citations with a `verify` tag, such as `[web search — verify]` and `[model knowledge — verify]`, carry higher fabrication risk and should be checked first. Claude is instructed never to strip or collapse the tags. The stated reason is that they tell the student which leads are raw research and which are model guesses to verify against a primary source.